A clinical researcher who runs patient studies sees colleagues in bioinformatics talking about Claude and assumes any AI training will expect him to write code. He has never used an AI tool, and he wonders whether there is a starting point for someone like him.

Claude Academy's AI Fluency for Scientists course (beta) is written for him as much as for his computational colleagues. Its intended audience is working scientists in the life sciences, and it names three kinds: bench, computational and clinical. The course requires no AI experience, so he can begin at the first lesson without preparing. A cell biologist who spends her day pipetting and a genomics analyst who spends hers at a terminal fall within the same audience.